Every week a help-desk engineer at a software vendor receives tickets from developers asking for a higher AI spending allowance, and she would like to stop handling each change by hand. The Claude apps gateway, the self-hosted service between Claude Code and Claude on Google Cloud, serves an admin API for spend limits. With it, an organization can set and change caps programmatically, including scripting cap increases, for example through a ticketing workflow. This matters because a developer at the cap gets 429 from the gateway until the period resets or an admin raises the cap. Information can travel the other way too: the gateway Admin API can feed spend-limit status straight into her ticketing system.